**First project with Claude, and my company set us up on Amazon Bedrock (the Messages API offering, not bedrock-runtime). Which models can shrink a long chat without pausing it?**

The feature you want is background compaction, also called async compaction: a summary is generated while the conversation continues, then replaces the messages it covered. On Amazon Bedrock it is in beta through the Messages API, with the `compact-2026-09-04` beta, for 11 models. They are Claude Fable 5.1 and Fable 5, Claude Mythos 5.1 and Mythos 5, Claude Opus 5.5, Opus 5, Opus 4.8 and Opus 4.7, Claude Sonnet 5.5 and Sonnet 5, and Claude Haiku 5.5. Amazon Bedrock (bedrock-runtime) is listed separately, with its own set of models.